**A consent prompt after admin consent was granted**

A member connecting Claude Desktop to Microsoft 365 may see a Microsoft consent prompt even though an administrator already selected **Grant admin consent**. That approval covers only what the Entra app registration lists under **API permissions**, so an unlisted permission is left out. An unlisted permission, or Microsoft Graph permissions never approved for the tenant, can also surface as Entra error `AADSTS65001`. For the Claude for Government Microsoft 365 connector, the list needs `User.Read`, `offline_access`, and each permission chosen under **Access** on the Config page. After filling the gaps, select **Grant admin consent**.